**I found an MCP example server in `servers-archived`. Is it still maintained?**

*It's under the modelcontextprotocol organization on GitHub, so I took it for granted that it's kept up to date like the rest.*

It isn't. The `modelcontextprotocol/servers-archived` GitHub repository holds archived Model Context Protocol (MCP) example servers. These servers are no longer actively maintained, and they are provided for historical reference only.

The current official reference servers are in a different repository, `modelcontextprotocol/servers`. Those are Everything, Fetch, Filesystem, Git, Memory, Sequential Thinking and Time. The repository name tells you which group a server belongs to: `servers` holds the current ones and `servers-archived` holds the historical ones.